The `session.usage` event in Claude Managed Agents (beta) delivers a cumulative snapshot of what a session has consumed. It appears on the session stream and is also kept in the event history. Its snapshot contains the same `usage` object that fetching the session returns, with token counts, server tool use, active time and list cost. When the session has a budget, the snapshot includes `budget` as well. The C# and Go SDKs name these `Usage` and `Budget`. Because the event carries the totals, polling the session is unnecessary.